**A rejected claim code doesn't call for a reinstall**

Dana, operations manager at a catering company, pastes a code on the Claude setup page and is told the claim code is invalid, expired, or already used. Assuming the installation is broken, she drafts a message asking the Slack admin to install the app all over again.

Reinstalling the app is not required. In Claude Tag, the Claude app in Slack, the code that pairs a workspace with a Claude organization works once and expires 15 minutes after Claude posts it, so all Dana needs is a new one. She should ask the Slack admin to send this again:

```
@Claude connect
```

When Claude replies with the fresh code, she pastes it right away on the setup page at `claude.ai/admin-settings/claude-tag`.